`external_storage.failed` is sent when a bucket used as customer-owned storage fails the check that Anthropic runs daily. Its counterpart, `external_storage.recovered`, is sent when the bucket passes again. Both event types were added on November 23, 2026 to organization webhooks, a Claude Platform feature that was in beta.

```
external_storage.failed
external_storage.recovered
```